A member who uses a `gmail.com` address gets no new account-level activities, such as `step_up_credential_enrolled`, in the Compliance API Activity Feed, because the organization cannot verify that domain. For domains it can verify, the feed records from the time of verification forward and fills in nothing from before. A company with both `example.com` and `eu.example.com` addresses has to verify each one, since a subdomain counts separately. A parent organization's SSO requirement carries over to each domain it adds. The procedure is the **Verify your domain(s)** step of the single sign-on (SSO) setup.